A project coordinator at a furniture maker asks Claude to get her a link to a cost spreadsheet in SharePoint, planning to paste it into an email to an outside supplier. That plan won't work, and it helps to know why in advance.

In Claude Desktop, the local Microsoft 365 connector creates links with its `sharepoint_create_sharing_link` tool, which arrived in version 19.9903.0 under the `Files.ReadWrite.All` scope. A link made this way opens only for people inside her organization, and only once they have signed in. It suits her colleagues in purchasing, not the supplier.

The link also grants viewing only by default. If she wants a colleague to change the figures, she has to ask Claude for an edit link. Should the sharing settings of her tenant or of that SharePoint site forbid the link she requests, Microsoft 365 refuses it.